**Why doesn't the `Content-MD5` header from my download look anything like the `md5` value in the file's metadata? I'm comparing them as strings.**

They are written in different encodings, so a plain string comparison isn't meaningful. In the Claude Compliance API, the `/content` endpoint for Claude-generated files sets `Content-MD5` in base64, following RFC 1864, and computes it over the exact bytes it serves. The `md5` field returned by `GET /v1/compliance/apps/chats/generated-files/{claude_gen_file_id}` is lowercase hex, describes the stored file, and is null when no stored hash is available. To check what you downloaded, hash the received bytes and compare against `Content-MD5`, since that header covers precisely what was served.